A property-management firm's developer is building a typed client for plugin publishing and models the error reasons as a fixed list. Parsing throws an exception on anything outside it.

The list is open. In the Claude Enterprise Plugins API, `error.details.error_code` distinguishes causes that share one HTTP status, with values such as `plugin_name_taken` (`409`) or `scan_failed` (`400`), and new codes might be added. The intended fallback for an unfamiliar code is the response's status: handle the error as you would handle that status.

So the client should keep the field as a plain string, match the codes it knows, and route the rest by status. An unknown code on a `400` goes down the same path as any other `400`. An unknown code on a `503` gets the usual `503` handling: retry with backoff, up to your own limit, if the request is safe to repeat.